Overnight, a bioinformatician at a small diagnostics startup ran a whole-genome job, and in the morning it had died with nothing but the number 137 to explain why.

The troubleshooting reference of the nextflow-development skill, in Anthropic's bio-research plugin (knowledge-work-plugins repository), decodes that number. Citing the nf-core docs, it lists 137 and 143 as exit codes meaning an nf-core pipeline ran out of memory. The fix is to raise the memory ceiling with the `--max_memory` flag:

```bash
--max_memory '32.GB'
```

For whole-genome sequencing (WGS), which is his case, the reference gives a larger value:

```bash
--max_memory '64.GB'
```

Four other exit codes point to the same cause. Codes 104, 134, 139 and 247 also indicate out of memory, and for these the reference says to increase `--max_memory` without naming a specific amount.